The `auto` permission policy hands the decision about each tool call in Claude Managed Agents to the server. It applies to agent tool calls and to MCP tool calls alike. For every call, the server evaluates it and then runs it, denies it, or pauses for your approval. The policy was introduced on September 10, 2026. At the same time, `agent.tool_use` and `agent.mcp_tool_use` events began carrying an `evaluation` field, placed alongside `evaluated_permission`, that reports how the call was evaluated.